Each month a nonprofit's digital officer has to show the board how its campaigns did. He gathers the numbers from a reporting tool and asks which such tools a plugin he is testing can connect to.

The answer sits in the Marketing analytics category of the marketing plugin in Anthropic's GitHub repository anthropics/knowledge-work-plugins. Its placeholder is `~~marketing analytics`, used in plugin files to mean whatever tool the user connects in that category. The plugin includes a Supermetrics server, and it names Google Analytics, Mailchimp and Semrush as other options. Supermetrics is among the MCP servers, or tool connectors, that `.mcp.json` pre-configures, though any MCP server in the category works. Each of the three alternatives also appears as an option elsewhere in the plugin: Google Analytics under Product analytics, Semrush under SEO, and Mailchimp under both Marketing automation and Email marketing.